# How to report unacceptable behavior in the claude-tag-plugins community

These steps follow the Code of Conduct of the GitHub repository anthropics/claude-tag-plugins.

**1. Check where the behavior took place.** The Code applies in all community spaces. It also reaches public spaces when a person is officially representing the community, for example by using an official e-mail address, posting through an official social media account, or acting as an appointed representative at an online or offline event.

**2. Compare the behavior with the Code's examples of unacceptable conduct.** These are:

- Sexual attention or advances of any kind, and sexualized language or imagery
- Personal or political attacks, trolling, and insulting or derogatory comments
- Harassment in public or in private
- Publishing another person's private information, such as a physical or email address, without their explicit permission
- Any other conduct that could reasonably be considered inappropriate in a professional setting

**3. Send the report.** Abusive, harassing or otherwise unacceptable behavior may be reported to the community leaders responsible for enforcement at **opensource@anthropic.com**.

**4. Know what the Code commits to.** It states that all complaints will be reviewed and investigated promptly and fairly. Every community leader is obligated to respect the privacy and security of the person who reports an incident.

**5. Expect the leaders to determine the consequence.** For any action that they deem a violation, community leaders follow the Code's Community Impact Guidelines, which have four numbered levels: Correction, Warning, Temporary Ban and Permanent Ban.